Claude plans are offered for three kinds of use: personal, team and enterprise. Anthropic's Claude product overview page says that they all offer varying usage and cost. In answering "How much does Claude cost?", the page gives no price of its own and refers readers to the Pricing page to choose the plan that is right for them.